**Comparison: what Blast Radius reports for file and Git commands**

Blast Radius, a Claude Code mod from the anthropics/claude-code-playground repository, intercepts certain Bash calls from Claude and measures them before they run. The user reads the report and presses Proceed to run the command or Cancel to refuse it; a refusal goes back to Claude with its reason. Commands the mod does not treat as risky are not held.

| Held command | Report in the pane |
|---|---|
| `rm -r`, `rm -f`, `rm -rf` | Files to be deleted, with count and total size; globs and `~` are expanded |
| `git clean` | Untracked paths to be removed, from `git clean -n` with the same flags |
| `git reset --hard` | Files with uncommitted changes, from `git status --porcelain`, plus `git diff --shortstat` |
| `git checkout -- .`, `git restore .` | Files with unstaged changes |
| `git push --force`, `-f`, `--force-with-lease`, `+ref` | Commits on the remote branch that the local HEAD doesn't have |

The rows differ in what is at stake. With `rm` and `git clean`, the report lists things that would disappear from disk, although the mod gathers them differently: it expands the `rm` targets and totals them, while for `git clean` it asks Git using the `-n` flag. With a hard reset the list covers uncommitted changes, whereas for `git checkout -- .` and `git restore .` it covers unstaged changes. A force push is measured against the remote branch, and the commits listed are the ones the push would drop.